OpenTelemetry API tracing lets Claude Platform export spans to your observability platform through a destination that you configure. It is available on all models, for both the Messages API and Managed Agents. The supported platforms are the Claude API, Claude Platform on AWS, and Claude Models on Google Cloud (Anthropic managed).